An HTTP 403 is a possible result of trying to delete an external key config through the Claude API. Of the two error codes listed specifically for Delete External Key, one uses status 400 (`external_key_in_workspace_policy`) and the other uses status 403. The code paired with 403, reported in `error.details.error_code` of the response body, is `sandbox_egress_restricted`.